# Design note: a question dialog with a Skip button (TypeScript Agent SDK)

**Goal.** Our host application shows a dialog whenever the agent calls `AskUserQuestion`, the built-in Claude Code tool for asking the user clarifying questions mid-run. The dialog offers a Skip button.

**Types.** We import from `@anthropic-ai/claude-agent-sdk/sdk-tools`, which exports input types for type-safe work with the built-in tools. `AskUserQuestionInput` is one member of its `ToolInputSchemas` union, alongside `AgentInput`, `BashInput`, `MonitorInput`, `FileReadInput`, `FileWriteInput`, `FileEditInput`, `GlobInput`, `GrepInput`, `NotebookEditInput`, `WebFetchInput`, `WebSearchInput`, `TodoWriteInput` and others.

**Rendering.** The dialog draws on the required `questions` array:

- `header` and `question` supply the text.
- `multiSelect`, a boolean, picks checkboxes or radio buttons in our UI.
- Each of the `options` shows its `label` and `description`, plus `preview` if present.

The remaining top-level fields are optional: `answers` maps strings to strings, `annotations` holds entries with optional `preview` and `notes`, and `metadata` can carry a `source`.

**Skipping.** Our `canUseTool` callback allows the call, echoes the questions and records the skip under the question's text. We store a boolean, `supportsUnanswered`, that is true only when `SDKSystemMessage.capabilities` includes `ask_user_question_unanswered_v1`, since `unanswered` should be sent only in that case.

```typescript
const text = "Which database should I use?";

return {
  behavior: "allow",
  updatedInput: {
    questions: input.questions,
    answers: { [text]: "The user skipped this question" },
    ...(supportsUnanswered
      ? { annotations: { [text]: { unanswered: "skipped" } } }
      : {}),
  },
};
```

With the annotation present, our logging can separate skips from answers when it reads `tool_use_result`.